**Q: Before we plan our rollout: is customer-paid usage limited to certain Claude models, and is it generally available on any of them yet?**

The feature you mean is Linked billing, part of Claude Platform OAuth, which lets customers pay for Claude usage in your product through their own Claude organization. On the Claude API, the Messages API supports it for all models, so it isn't confined to a subset of them.

It isn't generally available on any model, though. The status is Beta across the board. Claude Platform OAuth is a Beta Service, which means that endpoints, parameters, and behavior can change during the beta, and it might not be suitable for production use.